**The `Stainless-Generated-From` trailer in anthropic-sdk-python**

`Stainless-Generated-From: <sha>` is a git commit trailer that appears on every commit the code generator produced in anthropic-sdk-python, the official Python SDK for the Claude API. A hand-written commit has no such trailer. The SHA it records is the generator's own output for that commit, with no custom code in it. This command prints the latest value:

```sh
git log -1 --grep='Stainless-Generated-From' --format='%(trailers:key=Stainless-Generated-From,valueonly)'
```